**Q: What kind of request is the clinical-trial-protocol-skill meant to respond to?**

The description in the `SKILL.md` file of the clinical-trial-protocol-skill, part of Anthropic's anthropics/healthcare repository, lists four example phrases that call for it:

- "Create a clinical trial protocol"
- "Generate protocol for [device/drug]"
- "Help me design a clinical study"
- "Research similar trials for [intervention]"

The bracketed parts are placeholders for the user's own device, drug or intervention. Beyond those phrases, the description names one broader situation: the skill should also be used when developing FDA submission documentation for investigational products.